**Our next launch is coming up. I saved a launch-design-process skill in Claude last time, so should I go back to that old chat to use it?**

Use a new chat. Open your brand project in Claude, which is the project that keeps your brand guidelines, approved lines, and instructions together, and start a fresh chat there. Name the new launch and type `/launch-design-process`. Claude can then apply the same process to the new launch. The old chat was needed for creating the skill, because Claude turned that conversation into repeatable steps. Starting inside the project matters because each chat begun there uses the project's files and instructions. Read and evaluate the resulting design before you use or share it.